An analyst at a survey-coding service saw costs collapse after making Claude Haiku 5.5 summarize its long conversations sooner, and assumes shorter prompts alone explain it. Before forecasting further savings, the analyst needs the real cause.

For compaction at a token threshold on the Messages API, Anthropic measured $0.00605 USD per request at the default 150,000-token trigger and $0.00181 USD at 90,000, counted from the request after the first compaction through the last compaction. Most of that gap comes from pricing tiers: Claude Haiku 5.5 charges long context prices above 100,000 prompt tokens, and the 90,000 trigger stayed under that line. With every prompt priced at the rates for up to 100,000 tokens, the default would cost $0.00206 USD per request and 90,000 would save only 12%. Dropping further to 50,000 reached $0.00166 USD, a small additional gain.